No tool, skill or MCP server beyond the session agent's own is available to an agent that a workflow program defines in Claude Managed Agents (beta). Such an agent receives the full set, though your design shouldn't depend on that, because the API promises only a subset. Permission policies stay attached to the tools, the session resolves the MCP credentials, and the model matches the session agent's. Agents of this kind are called inline agents.